**Q: My understanding is that the Financial Advisors plugin for Claude can look over a client email for compliance problems before it goes out. Do I have that right?**

Yes. Compliance Check is one of six uses that the Claude marketplace listing names for the Financial Advisors plugin, and an outgoing email is the case it uses as an illustration. The example prompt reads: "Review this client email for compliance issues before I send it". In that example, the advisor asks for the review while the message is still unsent, so the check takes place before the email reaches the client. The plugin works with Claude and Claude Code.